When an analyst left the firm, Ingrid, a Claude Enterprise admin, went hunting for a button to review and wipe the tasks he had run with Claude on his laptop. She found no such button and suspected a permissions error.

Her permissions are fine. For local sessions, those that run on the user's own machine, Claude Cowork stores conversation history on that computer. This data is not subject to Anthropic's standard data retention policies, and admins cannot centrally manage or delete it.

Ingrid can still do half of what she wanted. Claude Enterprise admins can retrieve local session content through the Compliance API, so she can use it to review the analyst's sessions. Removal is the missing half: deletion endpoints for local sessions aren't available yet, so the Compliance API won't delete that history for her.